# Three requests, three commands: a scenario with Claude's text editor tool

A developer maintains a small module, `primes.py`, through an application that gives Claude the text editor tool. After the file has been read with `view`, the command for reading files and listing directories, three jobs remain. Each suits a different command.

**"The loop header is missing its colon."** The faulty text already exists and needs a precise change, which is the purpose of `str_replace`. The call finds its place by the exact text in `old_str`, and `path` identifies the file being modified.

**"Put a description at the top of the module."** Nothing is being replaced, so no existing string has to be matched. `insert` positions new text by line number instead:

```json
{
  "command": "insert",
  "path": "primes.py",
  "insert_line": 0,
  "insert_text": "\"\"\"Module for working with prime numbers.\"\"\"\n"
}
```

The value of `insert_text` lands after the line named by `insert_line`, and 0 puts it at the start of the file. Again, `path` is the file being modified.

**"Add unit tests in a separate file."** A new file calls for `create`. Now `path` says where the file should be made, and `file_text` delivers all of its content:

```json
{
  "command": "create",
  "path": "test_primes.py",
  "file_text": "import unittest\nimport primes\n\nclass TestPrimes(unittest.TestCase):\n    def test_is_prime(self):\n        self.assertTrue(primes.is_prime(2))\n        self.assertFalse(primes.is_prime(4))\n"
}
```

The `unittest` module arrives as one string, not as a list of lines. Every `\n` in the JSON marks a line break, and the spaces following it are the indentation of the next line. Both objects shown are the `input` part of a `tool_use` block, which the application executes in its own environment.